A day-seven follow-up for contacts who haven't responded is one example of the defined cadence on which follow-up drafts can be generated during customer interview outreach. The same workflow manages reply threads, deals with scheduling requests and books interviews through a connection to Gmail and Google Calendar via MCP (Model Context Protocol). It also updates the tracking sheet at each completed step, so the founder knows where every prospect stands in the pipeline. Anthropic's Founder's Playbook attributes this workflow to Claude Cowork.